Text to SQL, the conversion of natural language into SQL queries by a large language model (LLM) such as Claude, helps with integration and with complex query generation. For integration, it enables more intuitive interfaces for database interactions in applications and chatbots. For complex queries, an LLM can produce SQL that involves multiple joins, subqueries and aggregations, which can be time-consuming for a person to write. The Claude Cookbook guide published September 23, 2024 lists both benefits and uses `claude-sonnet-5-5` in its code.